An agent in Claude Managed Agents can write a program that organizes many other agents into phases and brings their results together. Those agents may be defined by the program or selected from a list the developer supplies. Execution happens on the server, in the background, as a single unit called a workflow run. The approach is named dynamic workflows, and it is part of the multiagent orchestration beta.